Which Admin API key can run a script that only makes `GET` requests against Claude Enterprise user management, such as a report built from the member list? In the beta launched on July 14, 2026 for Claude Enterprise (claude.ai) organizations, one scope was enough to reach all of the user-management `GET` endpoints. That scope was `read:org_audit`.